# How to fill in the `registry` block of a Clinical Trial Forecast project.json

In the Clinical Trial Forecast skill from Anthropic's anthropics/life-sciences repository, the `registry` field of project.json defines the searches that build the evidence base. The `forecast_scope.md` prompt gives Claude these instructions for writing it. This step deliberately has no web access, so the entries come from the input files and a specialist's existing knowledge, and Claude is told not to narrow early. Later steps widen the evidence from the run's files, and from outside sources if the person allowed them.

**Step 1: List the indications.** Put the trial's own indication first in `indications`. Add up to 2 more only if they hold precedent trials the forecast needs, for example a neighbouring indication where the same class ran phase 2 and phase 3. Give each a `ctgov_condition_query`, a ClinicalTrials.gov condition query specific enough that a pull stays in the hundreds.

**Step 2: Name the mechanism classes.** Write 10-30 entries in `mechanism_classes`, at the granularity the literature uses to compare drugs. An antibody and a small molecule against one target are separate classes. Omit "other", "non-drug" and "unknown", because the tools add them.

**Step 3: Define analogs.** Give 3-6 `analog_features`, the traits that make another program a precedent regardless of indication.

**Step 4: Choose pathway drugs.** Enter 5-25 `pathway_interventions`: drugs on the same target or pathway, and direct competitors. Use INNs or sponsor codes, one drug per entry, spelled as the registry lists them, and never a brand name, class name or dose. Include the drug under test when it is public, and skip old generic drugs with huge unrelated trial footprints. These trials are pulled in any condition, since phase 2 to phase 3 pairs in the class are the model's anchor.